Cache reads keep falling short in a podcast-editing agent on the Claude API. Before each call, the app slips the note "Keep speaker names consistent" into the message history, and on the next request it strips the note out to keep the transcript tidy.

Removing the note is the problem. Prompt caching reuses a stored prefix of the prompt only while its bytes match exactly, and deleting an earlier message is a history edit, so the cache misses from that point onward. On Claude Fable 5.2, Claude Mythos 5.2, Claude Fable 5.1, Claude Mythos 5.1, Claude Opus 5.6, Claude Opus 5.5, Claude Sonnet 5.6, Claude Sonnet 5.5 and Claude Haiku 5.5, every later thinking block is invalidated too.

The note should stay where it was sent. A `role: "system"` message with `clear_at: "next_user_message"` (beta `mid-conversation-system-clear-at-2026-08-21`) renders for one turn and never needs deleting.